**Add** and **Save changes** are the two buttons for naming test users on a Linked billing app (Claude Platform OAuth, beta). In the Claude Console, open the app from the OAuth apps page and go to the **Settings** tab. Under **Who can link**, find the **Test users** list. Type the email address of a person's Claude account and click **Add**, repeating for each person. Finish by clicking **Save changes**.